A supervising attorney juggling many student files wants to tell at a glance which papers are machine-assisted first passes and which are finished. Output from the `/legal-clinic:draft` skill, in Anthropic's claude-for-legal repository, opens with a prominent header that makes this visible. Its text reads:

```
AI-ASSISTED DRAFT — REQUIRES STUDENT ANALYSIS AND ATTORNEY REVIEW
This is a starting point, not final work product.
Every [VERIFY] and [FACT NEEDED] flag must be resolved before filing.
```

A [VERIFY] flag marks a legal or factual assertion that needs checking, and a [FACT NEEDED] flag marks a fact that the case notes lack. The document itself follows the header, in the practice-area template format with its flags inline. When he sees the header, he knows that the paper still needs the student's analysis and his review.